# The lifecycle of the Compliance API setting, stage by stage

An organization's Compliance API setting can pass through up to four stages, and each one has a rule about who acts or what follows.

**Stage 1: enabling.** The person who enables the API depends on how the organization is set up. In Claude Enterprise, the primary owner does it once, and the change covers every linked organization together. Under Centralized Management, the task belongs to a parent organization owner. In an eligible standalone Claude Console organization, meaning one with no parent, an organization admin enables it. Other organizations, including those with Enterprise Frontier Safeguards, should consult the Compliance API setup instructions.

**Stage 2: issuing a key for the Activity Feed.** The Activity Feed is the log of organization events. An organization admin creates a Console Admin API key in Claude Console to read it. Order matters here: the key receives `read:compliance_activities` only when it is created while the Compliance API is enabled. A key made before stage 1 lacks that scope.

**Stage 3: switching off.** In a standalone Claude Console organization without Enterprise Frontier Safeguards, an organization admin can turn off the **Compliance API** toggle. Whatever activity goes unrecorded during the off period cannot be recovered afterward. Events recorded earlier are unaffected, because turning the API off deletes nothing that was already captured.

**Stage 4: switching back on.** Recording resumes. The history then consists of the events from before the off period, a gap that stays unfilled, and new events from the point of re-enablement.